According to the logs, the beekeeping co-op's hive-report summarizer had twelve refused sign-ins overnight. The Claude Console's list of attempts shows none of them, and the volunteer developer wonders whether the page is broken.

That list is the authentication history for Workload Identity Federation, which exchanges an identity provider's JWT for an Anthropic token at `POST /v1/oauth/token`. An absent entry is itself a clue, and the logged status tells how to read it.

If the status was `400 invalid_request_error`, no entry is ever written, because Anthropic rejects those requests before confirming the federation rule's organization. The response message names the problem instead.

If the status was `401`, the usual explanation is that Anthropic did not recognize the `federation_rule_id`. The developer compares `ANTHROPIC_FEDERATION_RULE_ID` with the `fdrl_...` ID in the Console.